An asset manager is reviewing one slow-moving office lease. He wants to ask about its economics, its activity and the stages it has passed through, and his records are in Yardi Deal Manager. The Yardi Deal Manager plugin for Claude, which connects that data to Claude for conversational questions, lists six tools for deals, all beginning with `dm_deals_`:

```
dm_deals_get_active_deals
dm_deals_get_deal_activities
dm_deals_get_deal_economics
dm_deals_get_deal_id
dm_deals_get_deal_information
dm_deals_get_deal_stage_history
```

Going by the names, three match his questions: `dm_deals_get_deal_economics` for economics, `dm_deals_get_deal_activities` for activity and `dm_deals_get_deal_stage_history` for stage history. The other three are named for active deals, a deal's ID and deal information. These six form the largest group among the 14 tools on the plugin's Claude marketplace listing.